**Copying a session's files before you stop its sandbox**

Copying the session's files is a decision to make before a manual sandbox stop on self-hosted Claude Managed Agents. It matters when the session has ended, because stopping that session's sandbox can delete the files. The copy has a cost: the sandbox's code goes on running for as long as you're copying. A separate loss comes with the manual stop procedure itself, which discards any memory edits that the worker hasn't uploaded.